The Slideworks plugin for Claude, which builds PowerPoint decks, includes two components. One is a connector called Slideworks, and the address it connects to is `mcp.slideworks.io`. The other is a skill named `slideworks-deck`. Both appear under the heading "What’s included" on the plugin's page in the Claude marketplace.